A single idea from a webinar can come out of Claude Cowork as a 1,000-word blog article organized under H2 headings and also as a seven-part LinkedIn sequence that opens with a hook. The skill shapes each version differently because the prompt has told it the target channels. What produces that result is naming every output format in the request: a blog post, a LinkedIn thread, and three social posts.